**Output files of Subskill 2 (Decision & Notification), Prior Authorization Review skill**

Subskill 2, Decision & Notification, is the stage of the Prior Authorization Review skill that produces the authorization decision and the letter announcing it. The skill is a Claude Code skill for health insurance payers, published in Anthropic's anthropics/healthcare GitHub repository. This subskill creates two files:

```
waypoints/decision.json
outputs/notification_letter.txt   (or .pdf)
```

The JSON file is the final decision record. The second file is the provider notification, which may be saved as text or as a PDF. The skill's recommendations are drafts, and they require human review before they become final decisions.